**The `data/` directory and certificate renewal on Docker Compose**

`data/` has to be created again before any other renewal step if all of it was lost from a Docker Compose install of a Claude Enterprise MCP tunnel. One sign of that loss is Docker reporting `bind source path does not exist`. Once the data directory exists again, continue with the steps for a server certificate that expired or didn't renew.